The Helix GenoSphere plugin for Claude, which queries human genomics and longitudinal clinical data from the Helix GenoSphere™ dataset, provides five tools. Its Claude marketplace listing names them as follows:

- `get_variant_frequency`
- `check_gene_availability`
- `get_dataset_overview`
- `search_concepts`
- `get_patient_count`

The same listing describes the plugin as a read-only window into population-scale genomics that requires no SQL.